`docs/resources/`, a directory in the `anthropics/terraform-provider-anthropic` repository, lists the arguments of each resource in the Anthropic Terraform provider (beta). Each resource's page on the Terraform Registry is the other place to take them from. The repository's `examples/` directory adds working configurations. These references should be used instead of Claude API request bodies, whose shapes can differ from what a Terraform resource expects.